**Twenty turns in, a user grants my agent permission to send email. What are the steps to hand Claude the new tool without losing its reasoning?**

Two steps, both on the turn the permission is granted. First, append the email tool's definition to `tools` with `defer_loading: true`. Second, append a `role: "system"` message containing a `tool_addition` block that announces it; this uses the beta `mid-conversation-tool-changes-2026-07-01`, and the message has to follow a user message, such as the `tool_result` turn. On Claude API models with preserved thinking (Claude Fable 5.2 and Sonnet 5.5+, for example), where replayed `thinking` blocks are checked against the conversation that produced them, this leaves earlier blocks valid. A plugin or MCP server that connects late is handled identically.